`system_actor` labels a Claude Compliance API activity as automated background processing by Anthropic systems, performed without any user or customer credential. Its `service` field names the process when that is known and can be null. A separate type, `anthropic_actor`, indicates that Anthropic acted on the organization, through internal tooling for example. That type includes `email_address` for shape consistency with `user_actor`, but the value is always `null`, since Anthropic operators are not represented by individual email.